**Q: With client-side fallback in the Claude SDK, what happens if every model on my list says no? Should I catch an exception?**

An exception handler won't see that case, because you receive the last refusal as a response, not an error. Client-side fallback is beta middleware for the Messages API. Once a request is refused, it sends your original request to the next model in the list you configured. It keeps moving down the list until a model answers or there are no models left. If all of them decline, the final model's refusal is what comes back to your code. Your app therefore still needs a path for a refused response, even with several fallback models configured.